`environment.deleted` is a Claude Managed Agents webhook (beta) that fires on deletion even if the environment had already been archived. Its neighbors are stricter: `environment.archived` emits nothing when an archived environment is archived again, and `environment.updated` requires at least one changed field, so a no-op update is silent. `environment.created` marks creation. The work items of an environment generate no webhook events.